Before you switch off a cluster or host that serves a Claude Enterprise MCP tunnel alongside others, three jobs must be finished. Note the certificate authority (CA) fingerprints, hand the CA over when the first Docker Compose host departs and added hosts remain, and confirm with a test that another install works. Only then do you stop the departing install, revoke its tokens, revoke its CA when nothing else uses it, and delete its credentials. That order is the procedure for removing one install.